**Q: I put `ultrathink` in a prompt, it got safety-flagged, and Claude Code switched models. Is the rest of my session stuck at that raised effort?**

It isn't. Normally, when automatic model fallback moves a session to another model after a safety flag, Claude Code keeps the effort level that the flagged request ran at. Effort set for a single turn is an exception.

If you raised the flagged turn with `ultrathink`, or a skill's `effort` frontmatter set its level, that level applies to that turn. Later turns run at whatever level the effort resolution order, Claude Code's precedence for determining effort, gives the fallback model. You can confirm the session's level with `/effort status` and change it with `/effort`.